**What is the 3p-updates.md file in Anthropic's skills repo for?**

It is a set of instructions that tells Claude how to write a 3P update. The file lives at `skills/internal-comms/examples/3p-updates.md` in Anthropic's GitHub repository anthropics/skills, inside the internal-comms skill. "3P" stands for "Progress, Plans, Problems," the three headings of the update. A skill, in that repository, is a folder of instructions, scripts and resources that Claude loads dynamically to do better on specialized tasks. This particular file opens with "You are being asked to write a 3P update" and goes on to describe the audience, the tools to draw from, a workflow and the required format.